**`anthropic.sessions.events.*` span names**

Three OpenTelemetry spans, emitted by the Anthropic SDK and the Claude API, cover the session event endpoints of the Sessions API. `anthropic.sessions.events.send` traces `POST /v1/sessions/{session_id}/events`. `anthropic.sessions.events.list` traces `GET /v1/sessions/{session_id}/events`. `anthropic.sessions.events.stream` traces `GET /v1/sessions/{session_id}/events/stream`. For example, the SDK call `client.beta.sessions.events.send()` produces spans named `anthropic.sessions.events.send`, without `beta` in the name.